**Do finished jobs need sorting before you send them?**

Three background jobs end in a different sequence than Claude started them, and the user has also left a note. You don't have to arrange the outputs by call order or by finish time: the Claude Messages API takes them in any sequence within the `user` message. The note's position is the fixed part. With async tools, as in any other `user` message, text comes only after all of the `tool_result` blocks, including those that carry late results.